Claude Code 2.1.334 became the version that SSH hosts needed as of Claude Desktop v18.19841.1 (2026-12-01). The change mattered to administrators who install Claude Code on their SSH hosts themselves or serve it from their own mirror. They had to add 2.1.334 before computers updated. Until they did, updated computers might not start or reach SSH sessions on those hosts.